A garden centre's plant-care assistant runs on the Claude API, and its developer wants shorter waits. Scoring the live setup on the eval brings bad news: it sits below the agreed accuracy number before anything has been changed. She wonders whether to keep timing faster options against it anyway.

A measured latency search, which weighs many latency changes against each other on an eval, covers this case before any comparison runs. The baseline is normally the current setup. If that setup fails the quality bar, the first job becomes finding a configuration (a combination of model, effort and thinking) that clears the bar. That configuration then serves as the baseline from that point on, and later candidates run beside it. The developer settles this handling together with the five decision rules and writes it into the report file at the start.